**I run IT for our company, and leadership wants everyone using Claude Cowork. I assumed I'd just send people the beginner tutorials. Is there anything written for admins?**

Yes. If you're rolling Claude Cowork out to an organization, start with two resources meant for admins and IT teams: the enterprise admin guide and the rollout playbook.

The beginner material has a different purpose. "Get started in Claude Cowork in three steps" covers what comes before a first task (open Claude, run the guided setup, point Cowork at where the work lives), and "Introduction to Claude Cowork" teaches how to delegate multi-step work. For the organization-wide rollout itself, begin with the admin guide and the playbook.